A project ticket for a catering-order parser lists three separate chores: start keeping data in the parser's Claude Platform workspace, connect the company's encryption key, and agree to the terms about retention. The developer who picked it up is looking for three different places to do them. Under her organization's current arrangement, Anthropic doesn't store prompts or responses.

All three happen in one place. Her company is a legacy zero data retention (Legacy ZDR) organization, and the feature is customer-managed encryption keys (CMEK). She starts by choosing her CMEK setup page. In its attach step she:

- switches the workspace to Standard data retention (30 days)
- attaches the key
- accepts the data retention terms

After the key is attached, data retention can't be turned off for that workspace, so she should confirm that it is the right one first. The organization's other workspaces keep Legacy ZDR.